Onshape is one of the systems with a vendor-published MCP listed for the Claude for Manufacturing `custom-connector` skill. Its setup, as the skill gives it, has two parts: opt in to Onshape Labs, and Subscribe to the FeatureScript MCP Server app. Claude is told to state the cost as not public and unconfirmed. It includes no admin step, because none is documented. Like other setup steps in the skill, these are quoted word for word from the "Vendor-published MCP" table in `reference/known-systems.md`.